A consultant, Mei-Ling, wrote a tool that reports Plugin release history for one client and now wants to offer it to three more. Before quoting the work, she needs to know which of them can use it at all.

Her tool calls List Plugin Versions (`GET /v1/organizations/plugins/{plugin_id}/versions`), which belongs to Anthropic's Plugins API. That API is available to Claude Enterprise organizations only. Two groups are excluded: Claude Platform (Claude Console) organizations, and organizations with HIPAA readiness enabled.

Mei-Ling can screen each client with two questions. Is the organization a Claude Enterprise organization? Does it have HIPAA readiness enabled? Her client with only a Claude Console organization cannot use the endpoint, and neither could any client with HIPAA readiness turned on. A Claude Enterprise organization without that setting meets the availability conditions.